**Code review notes: moving a ticket-triage agent to `claude-sonnet-5-6`**

The pull request changes only the model ID, from an earlier model to Claude Sonnet 5.6 on the Claude API. I am requesting changes on four points before merge.

**1. The classifier step forces a tool call.** It requires Claude to call our labeling tool on every ticket. Forced tool use is a setting that can produce a 400 error on Claude Sonnet 5.6. Please check this step against "Request requirements" in the Sonnet 5.6 migration guide and note the result in the pull request.

**2. The summary step uses prefill.** It writes the first characters of Claude's answer itself and asks the model to continue from there. Claude Sonnet 5.6 can reject prefilled requests with a 400, so this step needs the same review.

**3. The shared request helper sets sampling parameters.** These are the parameters that tune how output is sampled. They can also cause a 400 error on Claude Sonnet 5.6, and since every call passes through this helper, every call is exposed.

**4. Limits are hard-coded for the old model.** Claude Sonnet 5.6 has a 1M-token context window and a 128K-token maximum output. We could update the constants, but the Models API lets a program query a model's limits and capabilities from code, which is worth considering here.

To get a list of breakages without touching files, ask Claude with this prompt:

```text
/claude-api list what breaks moving to claude-sonnet-5-6. Don’t edit code.
```